**Code Review analytics dashboard**

The Code Review analytics dashboard, at https://claude.ai/analytics/code-review, shows organization-wide activity for Code Review for Claude Code, the GitHub pull request (PR) reviewer on Team and Enterprise plans. **PRs reviewed** is the daily count of pull requests reviewed over the selected time range. **Cost weekly** is the weekly spend. **Feedback** counts review comments that were auto-resolved because someone addressed the issue. **Repository breakdown** gives per-repo counts of PRs reviewed and comments resolved.